# Admin checklist: three browser controls under Organization settings > Capabilities

Organizations on Claude Team and Enterprise plans manage several controls for the built-in browser (in Claude Desktop) and the Claude in Chrome extension from `https://claude.ai/admin-settings/capabilities`. Each control below has a detail that is easy to miss.

**1. Site allowlist and blocklist.** Look for **Browser access** and select **Manage site permissions**. Some layouts don't show **Browser access**; in that case the lists are under **Site permissions** in **Organization settings > Claude in Chrome**.

**2. One-time sign-in codes.** This toggle decides whether Claude can find sign-in codes in users' connected apps for approval, in organizations where the feature is available.
- It applies to the whole organization.
- Passcodes fall under the same toggle.
- Turning it off leaves users able to type a sign-in code themselves, while Claude can no longer find a passcode for them to approve.
- Allow up to an hour for a change to reach a desktop app that was already running.

**3. CAPTCHAs and other human checks.** This setting lets users select **Let Claude try** on a CAPTCHA, and organizations that have enabled HIPAA can't use it.
- Sign in as an Owner or Primary Owner to turn it on.
- A list of roles may open. Review the roles that are selected, then click **Turn on**.
- Enterprise users with custom roles also need the capability of the same name.